Midway through adding a new print shop to the addresses that may call Claude, a photo-book company's laptop script hung and then gave up. The developer assumes the change was lost.

It may have gone through. After a timeout, a 503 or an automatic retry on the beta IP allowlist Admin API (header `admin-ip-allowlist-2026-10-22`), an earlier attempt might have been saved. Wait a few seconds and read the list before trying again, as in this Python SDK check:

```python
client = anthropic.Anthropic()

allowlist = client.beta.organization.ip_allowlist.retrieve()

print("198.51.100.0/24" in allowlist.ip_ranges)
```

If the shop's range is present, the work is done. If it is missing, send the write again based on this fresh read. Two guarantees limit the damage: a refused request saves nothing, and repeating a write that was saved changes nothing, as long as nothing else changed the list.